`POST /v1/environments/{id}` updates an existing environment in Claude Managed Agents (beta). An environment is the configuration template from which session containers are spun up, and the update affects only new containers. Sessions that already exist keep the config they originally had.

```
POST /v1/environments/{id}
```